The Claude Cookbook notebook "Introduction to Claude Skills" (October 14, 2025) needs a one-time Python environment setup in the `claude-cookbooks/skills` directory:

```bash
cd /path/to/claude-cookbooks/skills
python -m venv venv
source venv/bin/activate   # macOS/Linux
venv\Scripts\activate      # Windows
pip install -r requirements.txt
cp .env.example .env
```

Use only the activation line that matches your operating system. Edit `.env` to add `ANTHROPIC_API_KEY`. In VSCode, click the kernel picker, select "Python Environments..." and choose `./venv/bin/python`. In Jupyter, open the Kernel menu, choose Change Kernel and select the kernel matching the venv.